The review checklist for enterprise Agent Skills is a set of steps to complete before deploying any Skill, whether it comes from a third party or an internal contributor. Its first step is to read all content in the Skill directory. That means `SKILL.md`, every markdown file that is referenced, and any scripts or resources bundled with the Skill.